To have Claude Enterprise usage and cost reports grouped by tag, an organization can look up its existing tag keys (reporting categories such as cost code), add values under a key, and then set tags on individual claude.ai projects. Each of these steps can be carried out through the Admin API for project tags, which is in beta for eligible Claude Enterprise organizations according to Anthropic's Dec 10, 2026 changelog entry.